**Compliance API local session endpoints: Claude Science and Microsoft 365**

The Compliance API local session endpoints return transcripts of sessions on users' machines. On August 26, 2026, they gained two more sources, in beta for Claude Enterprise organizations. Claude Science sessions carry the `product_surface` value `claude_science`. Claude for Microsoft 365 sessions in Excel, PowerPoint, Word, and Outlook carry `product_surface` values that begin with `office_agents`. Requests use the organization's existing Compliance Access Key and the `read:compliance_user_data` scope. This endpoint returns one transcript:

```
GET /v1/compliance/apps/sessions/local/{session_id}/messages
```